**The Claude Agent SDK: what it is and the terms it comes with**

The Claude Agent SDK is Anthropic's toolkit for building AI agents in code. Its defining feature is that those agents have the capabilities of Claude Code. A developer writes a program, and the program puts those capabilities to work as an agent.

Agents built this way can be autonomous. Four abilities describe their range. They can understand codebases, they can edit files, they can run commands, and they can execute complex workflows. An agent made with the SDK is therefore able to act on a project by changing files and running commands, in addition to understanding the code it finds there.

The SDK has carried two names. It was earlier called the Claude Code SDK, and it is now the Claude Agent SDK. The change involves more than a label, because moving from the Claude Code SDK brings breaking changes. Anthropic describes them in a migration guide at https://docs.claude.com/en/docs/claude-code/sdk/migration-guide, and anyone with code written under the older name should read it.

Use of the Claude Agent SDK falls under Anthropic's Commercial Terms of Service. Those terms still apply when a developer uses the SDK to power products and services offered to the developer's own customers and end users. One exception exists. To the extent that a specific component or dependency is covered by a different license, as indicated in that component's LICENSE file, the Commercial Terms of Service do not govern it.